Two teams at a parcel-locker company each built their own signature checker for access records. The warehouse team hard-coded a list of trusted fingerprints, while the mobile team keeps a local copy of the keys. Now both ask what to do when the signing key is replaced.

They are verifying the Access Transparency transparency log (beta, served by Claude Platform's Compliance API), and the answer depends on how each verifier trusts keys.

The warehouse verifier pins the published fingerprints. It needs the new fingerprint and its switch date loaded before that date arrives. Anthropic announces planned rotations at least 30 days ahead in the published key fingerprints, so there is time.

The mobile verifier holds the verifier key set locally. When it meets a signature whose key hash it does not hold, it fetches the set again.